An organization webhook endpoint that already exists can be brought under Terraform management by its ID. With the Anthropic Terraform provider, the ID replaces the placeholder at the end of a command like the following one:

```shell
terraform import anthropic_beta_organization_webhook.example_beta_organization_webhook '<webhook_endpoint_id>'
```

The resource type that receives the imported endpoint is `anthropic_beta_organization_webhook`, and `example_beta_organization_webhook` is the label the resource has in the configuration.